An eval that neither its audit nor its owner can vouch for is not discarded outright: it counts as one input source alongside others such as logs or support tickets. If only its inputs hold up, they stay and the grading is built again. If the audit and the owner both trust it, new work starts from it and its grading remains in use. These three outcomes are how `/claude-api build-eval` decides the extent of reuse when a Claude application already has an eval.